**Five mistaken beliefs about API errors in `limited` sandboxes**

Each belief below concerns code that calls the Claude API from a `limited` cloud sandbox, a sandbox with restricted network access in Claude Managed Agents (beta, `managed-agents-2026-04-01`).

**"My key works, so the call should work."** A valid key is not enough. The Claude API answers restricted calls with 400 or 403 regardless, and file uploads or downloads can end in 404.

**"A 404 on a download means the file is gone."** It may still exist. The 404 for file upload and download requests gives no reason, so it resembles a missing file. Find out which organization owns the API key; if it is another organization, relocate the call outside the sandbox.

**"One more hostname will clear it."** The 400 and 403 restriction errors originate in the Claude API. Extending `allowed_hosts` (written `allowedHosts` in Java and PHP, `AllowedHosts` in C# and Go) leaves them in place. The calls need to move out of the sandbox.

**"Every vault error is a 403."** An attempt to validate an `mcp_oauth` vault credential gets a 400. Its message starts with `Requests sent from a sandbox with restricted network access are not allowed to validate a credential.`

**"A rejected fallback credit can only be solved by moving the call."** Moving the Messages API call is one option. The other is to resend the request without the credit after the 400 fallback credit error arrives. Developers working through Claude Code or the Claude Agent SDK get that second behavior automatically.